`--permission-prompt-tool` must accompany `--resume` when you resume a deferred Claude Code session (one paused by a `PreToolUse` hook's `"defer"`) in plan mode, so that Claude Code can present the plan for approval. This requires Claude Code v2.1.246 or later, and other conditions also apply. A `-p` resume doesn't restore any other stored permission mode; it starts in the mode a new `claude -p` run would use. Pass `--permission-mode` or `--dangerously-skip-permissions` again if the deferred session used one.